**What PR Steward does when you haven't picked an option**

For someone who has never chosen a personal option, Claude Code's PR Steward agent goes by the setting of each GitHub repository. This is easy to misread on claude.ai, since the **PR Steward** section in **Settings > Code** already marks one option as selected at that point. The repository's setting keeps applying until you make a choice yourself, even though the page displays **Act on its own**.